A startup CTO tested his new incident playbooks on ten past incidents, and six diagnoses came back acceptable. The company is young, with little history to learn from, and he wonders if six is close enough.

The setup gate (Phase 3) in Anthropic's On-Call Kit says no. As `eval/replay.md` defines it, at least 70% of diagnoses must be graded ✅ Correct or ⚠️ Partially correct, and zero may be 🚫 Harmful. Six of ten is 60%, below the bar.

A team that misses applies the proposed playbook diffs from the evaluation, reviewed by a human, and re-runs with fresh holdouts, meaning resolved incidents the playbooks were not mined from. The kit anticipates his excuse: "Never lower the bar; thin history means more mining, not more optimism." Mining is the kit's term for drafting playbooks from past incidents.